The `exam-forecast` skill of the law-student plugin, in Anthropic's claude-for-legal repository, gives its forecast template a heading called "Professor hobby horses to watch". Hobby horses here are topics a professor returns to, listed with how many past exams they appeared in, alongside recurring trap patterns such as "hides jurisdictional issue in otherwise-clean facts". A separate heading, "Topics covered this semester but rarely tested", lists material with the instruction "don't skip, but don't over-weight".